**The `auto` auto-compact window in Claude Code**

`auto` is the default auto-compact window for `claude -p` runs (Claude Code's non-interactive mode) and for Agent SDK sessions. The auto-compact window is the size that determines when a session compacts. `auto` is not one fixed number: Anthropic tunes the size per model. It applies only if you haven't set an auto-compact window yourself.